**Q: Counted one more thread than I have subagents in Claude Managed Agents. Bug?**

Most likely you're counting the primary thread. In Claude Managed Agents (beta), the full list of a session's threads includes it alongside the child threads. You can spot it by `parent_thread_id`, which is `null` (`None` in Python) for the primary thread; every other thread is a child thread.

A second field, `workflow_run_id`, is `null` except on threads that belong to a workflow run. This Python loop sorts threads by both fields:

```python
for thread in client.beta.sessions.threads.list(session.id):
    if thread.parent_thread_id is None:
        print("primary", thread.id)
    elif thread.workflow_run_id is not None:
        print("workflow run thread", thread.id)
    else:
        print("child", thread.id)
```